The Claude Tag analytics page, at `claude.ai/analytics/claude-tag`, reports on spending by Claude in Slack channels. It shows spend trends, projections, and per-channel reports. The page is read-only, so nothing about Claude Tag can be changed from it. Anyone who has permission to view the Analytics dashboard can open it.